A spectrophotometer export on Leila's screen places an absorbance reading beside the concentration worked out from it. As the postdoc preparing this data for a shared system, she wants to know whether the two numbers end up in the same place after conversion.

They do not. The instrument-data-to-allotrope skill, part of the bio-research plugin in Anthropic's anthropics/knowledge-work-plugins repository, converts instrument files to Allotrope Simple Model (ASM) format and marks one rule as important: raw measurements must be separated from calculated or derived values.

- Raw data, meaning direct instrument readings, goes in `measurement-document`.
- Calculated data, meaning derived values, goes in `calculated-data-aggregate-document`.

The skill lists concentration from absorbance as a calculated field for spectrophotometers, so Leila's concentration belongs in `calculated-data-aggregate-document`. For harder cases, `references/field_classification_guide.md` gives detailed guidance on raw versus calculated classification.